A warehouse assistant built on Claude Managed Agents marks a task as finished whenever its session goes quiet. Staff then discover reorder tasks that were never completed, because the agent had stopped to wait for an approval.

Going idle has more than one cause. The `session.status_idle` event includes a `stop_reason` field that explains why the session stopped and what kind of further action the user must take. An idle event can carry this value:

```json
"stop_reason": {
  "event_ids": ["sevt_123"],
  "type": "requires_action"
}
```

Here `type` is `requires_action`, which a session reports when it is blocked on a `user.tool_confirmation` (approving or denying a tool call) or a `user.custom_tool_result` (the result of a custom tool call). The assistant should inspect `stop_reason` on every idle event and send the awaited response in this case. A session paused at its spending cap reports `budget_reached` instead.